`addTool(TagDocument.class)` on the beta `MessageCreateParams` builder of the Anthropic Java SDK throws an `IllegalArgumentException` when the application's tool class looks like this:

```java
import java.util.Map;

static class TagDocument {
    public Map<String, String> tags;
}
```

The SDK derives a JSON schema from a tool class, and `addTool()` checks that schema by default. A `Map` field is among the things that the check doesn't allow, and so is the schema keyword `minimum`. Both are examples of a broader rule: anything that the check disallows produces the same exception.